Up to 60 seconds of clock skew is the allowance a verifier should make when deciding whether a Claude Tag identity token from Federated agent access has expired. Cloud providers add grace of their own, so the stated expiry time is best understood as the first point at which the token might be refused, with no promise that refusal begins exactly then. Both rules concern the same field of the JWT, the `exp` claim.